**Q: I heard Chat and Cowork unified gets forced on for every Claude Enterprise organization on November 16, 2026. Is there no way to opt out?**

It isn't forced. On November 16, 2026, Chat and Cowork unified, the new unified Claude experience, turns on by default only if no admin has turned it on or off for your organization. An existing choice stays in place. Owners and Primary Owners can also turn it off at any time in Organization settings > Capabilities.

If Chat or Cloud code execution and file creation is off, nothing turns on that day. After November 16, 2026, though, the new experience turns on as soon as both capabilities are on.